**Subagent thread: where its settings come from and how long its history lasts (Claude Managed Agents, beta)**

A subagent thread is the event stream in which a delegated agent runs inside a multiagent session. Its model, system prompt, tools, MCP servers and skills are read from the config of that subagent. The thread is also persistent. When the coordinator, the agent doing the delegating, sends a follow-up to a subagent it called before, the subagent still holds its prior turns.